# Case comparison: five uploads meet one sensitivity label rule

Suppose a Claude Enterprise organization uses Inference hooks file checks (beta). Its AI security server gets a file frame for each covered upload and applies a rule with two parts: deny on a blocked Microsoft Purview sensitivity label, and deny when `file.sensitivity_labels.type` is `unreadable`. Anthropic reads labels from the file's own bytes for Word, Excel, PowerPoint and PDF files, with **Send file content** on or off.

1. **A workbook with a blocked label.** On a `found` answer, `labels` lists up to 16 labels. One `label_id` equals a blocked GUID, so the server denies.
2. **A workbook with a sublabel of that label.** The file names only the label that was applied. The rule matches only if the sublabel's own GUID is on the blocked list.
3. **An encrypted newer Office workbook with no readable label.** The answer is `unreadable`: the file can hold a label, but none could be read. The rule stops it. The same denial also hits old Office files with no label, damaged files, and PDFs that need a password or key and have no readable label.
4. **An encrypted PDF that opens with no password.** It normally gives `found`, so the `unreadable` branch never sees it.
5. **The labeled workbook inside an encrypted ZIP file.** This normally gives `not_applicable`, the answer for file kinds that Anthropic reads no labels from, such as images and text files. The server has to decide from the frame's other fields, and from content if it is sent.

A sixth upload could be the first workbook with its label removed. Labels are only text in the file, and anyone who can edit the file can change or delete them. The rule catches mistakes, not deliberate evasion, so finding no label isn't enough reason to allow a file.